**Design note: which Managed Agents request owns which setting**

A scheduled job on Claude Managed Agents (beta, `anthropic-beta: managed-agents-2026-04-01`) draws on an agent, an environment and a deployment. This note records where each decision goes.

**The environment describes where sessions run.** Its create request needs a `name` and may include a `description` and `metadata`. The `config` object holds three things: `type`, either `cloud` or `self_hosted`; `networking`, a union whose `type` is `unrestricted` or `limited`; and a `packages` object. Choices about hosting, network access and packages are made here.

**The deployment ties an agent to an environment and a schedule.** CreateDeployment cannot be sent without `agent` and `environment_id`. The `agent` value follows CreateSession's rules, so it may be a string ID, a versioned `{type: "agent", id, version}` object, or the `agent_with_overrides` form. We prefer the versioned object for this job because a string ID is shorthand for the latest version. The body also accepts `name`, `async_tools` (for example `{"type": "enabled"}`), `initial_events` and `schedule`.

**Session-level options carry over unchanged.** Optional session configuration such as `resources`, `vault_ids` and `budget` works on a deployment as it does on CreateSession. A repository resource or a vault ID list written for a manual session can be reused in the deployment body:

```json
{
  "name": "Weekly compliance scan",
  "agent": { "type": "agent", "id": "agent_abc123", "version": 4 },
  "environment_id": "env_abc123",
  "vault_ids": ["vlt_abc123"],
  "budget": {
    "type": "limit",
    "max_list_cost": { "amount": "2500", "currency": "USD" }
  },
  "schedule": {
    "type": "cron",
    "expression": "0 20 * * 5",
    "timezone": "America/New_York"
  }
}
```

The `"2500"` amount is in cents and equals $25.00.